**A partner site wants to know where our Claude agent's visits will come from. Do I send them Anthropic's network details?**

Send your own. Claude's browser use tool is a client-side toolset: your application runs every call against its own browser automation, and none of it runs on Anthropic's side. Because the browser lives in your environment, the sites Claude visits see the network identity of your executor, the code that carries out those calls.

Data flowing the other way is in your hands too. Page content reaches the Claude API only as the tool results you return, such as page text or a screenshot.